**Q: I let go of the push-to-talk key in Claude Code and the text just sits there. I expected it to send. Can it?**

Waiting is the default. In hold mode of Claude Code voice dictation, releasing the key inserts the transcript and leaves it to you to press `Enter`. To send on release, add `"autoSubmit": true` to the `voice` settings object:

```json
{
  "voice": {
    "enabled": true,
    "autoSubmit": true
  }
}
```

Automatic sending happens only when the transcript contains at least three words, so shorter ones still need `Enter`. In shell mode, with Claude Code v2.1.333 or later, the transcript waits for `Enter` even when `autoSubmit` is on.